**Why the curly braces in `fetch_svid(audience={AUDIENCE})`, and what should go inside them for Claude?**

In the Python `spiffe` library, the `audience` argument of `fetch_svid` is a set of strings, so the braces build a one-item set. When you fetch a JWT-SVID (the short-lived identity token from Idira Secure Workload Access) to exchange for Claude API access through Workload Identity Federation, that item is the Anthropic audience:

```python
from spiffe import JwtSource

AUDIENCE = "https://api.anthropic.com"
jwt_source = JwtSource()
svid = jwt_source.fetch_svid(audience={AUDIENCE})
```

A set can hold more entries, but leave this one at a single value. If the JWT-SVID also lists another service's audience, that service could present the token to Anthropic.